**Three business domains, one loaded at a time**

Revenue metrics, pipeline data and usage analytics can share one Agent Skill without all entering Claude's context. Each topic gets its own file: `reference/finance.md`, `reference/sales.md` and `reference/product.md` respectively. An overview in `SKILL.md` directs Claude to them. A revenue question leads Claude from the overview to a single bash read of the finance file, while the sales and product files cost no tokens as long as they go unread. This layout is the `bigquery-skill/` example.